The seasonal trail-conditions assistant at a ski resort is due to be switched off in spring, and the developer hopes to pause it and flip it back on in December. Claude Managed Agents (beta, header `managed-agents-2026-04-01`) has an archive operation for agents, but it is not a pause button. An agent is a reusable, versioned configuration, and archiving makes it read-only for good: the archive cannot be undone, and the API rejects updates to an archived agent.

Guests in the middle of a conversation are unaffected, because sessions that are already running continue. New sessions, however, cannot reference the archived agent. In Python the call is:

```python
archived = client.beta.agents.archive(agent.id)
```

Since this resort wants the same agent back in winter, archiving does not fit its plan. It fits an agent that will never be used to start another session.